Model, token limit and prompt are set through chained builder calls before a Java program streams from Claude. In the Anthropic Java SDK example below, the model ID is the string `"claude-opus-5-6"`, the limit is written as the `long` literal `64000L`, and the prompt is added as a user message. Calling `.build()` turns those settings into the object that `createStreaming` accepts, a `MessageCreateParams`.

```java
MessageCreateParams params = MessageCreateParams.builder()
    .model("claude-opus-5-6")
    .maxTokens(64000L)
    .addUserMessage("Write a haiku")
    .build();

try (StreamResponse<RawMessageStreamEvent> streamResponse = client.messages().createStreaming(params)) {
    // consume the events
}
```